**Q: Wrong tool? I ran `/claude-api latency-optimize` hoping to trim our monthly Claude API spend, and everything came back in seconds.**

That workflow targets time per completed task, meaning the wait your users feel, so seconds are what it works to reduce. The claude-api skill handles spend with a sibling workflow called `cost-optimize`, which has its own cost-optimization guide. If dollars are the real problem, start there.

The two overlap in places. `latency-optimize` reports seconds, quality and cost together, and when both time and money matter it carries both columns in every table. If Claude offers to move from the latency work into `cost-optimize`, agreeing only starts that workflow. Its sign-offs and any billed runs still need their own yes from you.